A reporting agent drops Claude's replies when they are empty or when `max_tokens` cuts them off in the middle of a tool call. Then a slow query finishes, and the developer has to decide where its result belongs.

With async tools on the Claude Messages API, a call first gets a `status: "running"` result and more results later. After a response is left out of `messages`, the last `user` message is still the end of the list, so the new result goes in that same message. A message can contain only one result for each call, so the code first checks what is there.

With nothing for the call, add the result. With the first running result, replace it with a final result alone, or leave it unchanged if the new result is also running. With a progress update (a later running result), replace it with both outputs and the new `status`.